A security lead at a regional grocery chain wants a plan for replacing the company's encryption with newer standards. The main government document she has found seems aimed at defense and intelligence systems, and she wonders whether it applies to a retailer at all.

Anthropic Cybersecurity Lead Michael Moore addressed this in "Seven security projects for defenders to start now," published December 18, 2026. He wrote that the NSA's guidance on post-quantum cryptography (PQC) "is written for National Security Systems, but it is a good starting point for any security team." She can therefore use it even though her company is not its intended audience. The first step Moore gives for a PQC migration is to name an owner and start an inventory of cryptography, covering both key exchange and signatures.